Fatima's "save preferences" button works on her laptop but fails in some deployments of the internal agent she wrote with Claude's TypeScript Agent SDK. The button calls `updateSettings()`, the `Query` method that writes one allowlisted key to a settings file on disk.

The call rejects in three cases, so she checks each:

1. The request carries a key other than the one the source allows. `"localSettings"` takes only `outputStyle`, and `"userSettings"` takes only `effortLevel`.
2. The session runs over a remote transport.
3. The session's `settingSources` option excludes the source she named, for example when she writes to `"userSettings"` from a session that doesn't load it.

She had also planned a "reset to default" button that removes a saved value. `updateSettings()` can't back that button, because deleting a key isn't supported.